The Enterprise Frontier Safeguards (EFS, beta) application in Anthropic's Verification Portal asks where your company uses Claude and who uses it. Cloud admins should list IDs for your other Claude organizations, AWS accounts, Google Cloud projects, and Azure subscriptions that use Claude; for Google Cloud, give project numbers. The product team answers whether anyone outside the company uses a product you built on Claude and whether those people can prompt the model. A link to that product and a short description are also requested.